The Statement of Compliance is the part of the NIH/FDA protocol template, used by Anthropic's clinical-trial-protocol skill, that comes just before Section 1. It has to say that the trial will be conducted in compliance with the protocol, with International Conference on Harmonisation Good Clinical Practice (ICH GCP), and with applicable state, local and federal regulatory requirements. Two example statements are supplied, and the author selects one of them.